A rider sees a charge on her trip receipt that she does not recognize. She remembers long waits for help and wonders what will happen if she contacts support.

At Lyft, she reaches an AI assistant powered by Claude, which handles charge disputes among other rider issues. The assistant greets customers by name and investigates their specific situation. According to Anthropic's Lyft case study, it resolves issues in seconds rather than minutes. The comparison given there is concrete: what once required a 5-to-10-minute wait followed by extended back-and-forth now happens in seconds. Not every case ends with the assistant. Those that need human judgment, such as complex disputes or safety concerns, are routed to a human agent.